Splitting a request in two is one approach to JSON reasoning tasks on Claude Sonnet 5.5, meaning tasks that need a few steps of working out and a JSON reply. One Claude API request produces the answer, and another produces the JSON. Testing showed high answer accuracy and high JSON compliance with this pattern. Its cost and latency, however, were both very high.